**Q: Am I remembering correctly that Resend templates mark variables with three curly braces, and that the Claude connector can work with them?**

Yes on both counts. The Resend connector in the Claude marketplace supports composing template content, and it supports placeholders written in triple curly braces:

```
{{{VARIABLE}}}
```

Beyond composing content, the connector manages the email templates themselves. It can create, list, get, update, publish, duplicate and remove them. Among the connector's tools, the ones that deal with templates include `compose-template`, `create-template` and `duplicate-template`, so an AI agent can write a new template or copy an existing one when you ask in natural language.